A minimum order quantity (MOQ), as the velocity and reorder reference of the inventory-planner skill in Anthropic's small-business plugin describes it, is almost always a floor on the whole vendor order and not on each line. Vendors set a minimum dollar or unit amount per shipment. The reference says to check the order total against that minimum first, since three items that each fall short may clear it together. Splitting one line to hit a shipment minimum, it adds, orders stock nobody needs.